**The regional AWS URL for archiving an agent**

A POST to the following address archives a Managed Agents agent, with the region and agent ID filled in from shell variables:

```
https://aws-external-anthropic.$AWS_REGION.api.aws/v1/agents/$AGENT_ID/archive
```

Besides its AWS credentials, the documented request carries three Anthropic headers:

```
anthropic-workspace-id: $ANTHROPIC_AWS_WORKSPACE_ID
anthropic-beta: managed-agents-2026-04-01
anthropic-version: 2026-10-21
```

This is the form that the beta Archive Agent call takes on Claude Platform on AWS, where the host replaces `api.anthropic.com` and the path `/v1/agents/{agent_id}/archive` stays the same.